**`mid_turn` events and `prompt.id` joins in Claude Code**

A `claude_code.user_prompt` event whose `delivery.mode` is `mid_turn` records a prompt that Claude Code took from the queue during a turn, and it carries the `prompt.id` of that running turn. `prompt.id` is the identifier linking the OpenTelemetry events produced while processing a prompt. Joining `user_prompt` events to other events on `prompt.id` therefore repeats the turn's rows for every `mid_turn` event. Restrict the join to `user_prompt` events that have no `delivery.mode` attribute. The `delivery.mode` attribute requires Claude Code v2.1.324 or later.